Three weeks before a regional nursing conference, Dele still has to write the minute-by-minute schedule for the crew, the emails to attendees and, afterwards, a summary for the board. His drafts so far read as if they describe three different events.

An event planning workspace suits this job, and in the Claude app it takes the form of a project: a self-contained space whose uploaded documents Claude references in every chat inside it. Dele creates the project and adds the venue contracts, speaker bios and attendee data with "Add" or "+" under "Context" or "Files" on the project's main page. From there, Claude can help generate run-of-show documents (the crew's detailed schedule), attendee communications and post-event reports, and these stay consistent with the conference's theme.